**Q: I ran the MCP Inspector with `--method` and it wasn't accepted. I thought `mcp-inspector` was one program with one set of flags?**

The `mcp-inspector` binary of the MCP Inspector is a launcher sitting in front of three clients: web, CLI and TUI (terminal interface). It reads its own flags and hands every other argument to whichever client you selected. Each client defines its flags separately, so an option one client understands can be unknown to another. `--method` belongs to the CLI only, and the launcher picks the web client unless told otherwise. Select the CLI first:

```bash
mcp-inspector --cli node build/index.js --method tools/list
```

When a flag is rejected, check which client owns it and which client you actually launched.